# Four assumptions from Claude Fable 5.1 that fail on Claude Fable 5.2

Migration from Claude Fable 5.1 is mostly drop-in, which makes it easy to carry these beliefs along unexamined.

### "Our prompt already keeps thinking short."

A line such as "answer directly without deliberating" usually works on Claude Fable 5.1. Anthropic's tests found that it didn't stop Claude Fable 5.2 from thinking at `medium` effort or above. Take such lines out, and lower the effort level, the parameter that governs thinking depth, when you want less of it.

### "Higher effort only means the same session with deeper thinking."

In an agentic coding product, Anthropic saw Claude Fable 5.2 hand review of its own work to subagents at higher effort levels, such as `xhigh` and `max`. Claude Fable 5.1 did not do so on the same tasks. A large share of what a session costs can come from subagents, so look at session cost before choosing those levels.

### "All the Fable models draw on one rate limit."

Claude Fable 5.1 and Claude Fable 5 do share a limit. Claude Fable 5.2 has its own. Headroom on `claude-fable-5-1` says nothing about `claude-fable-5-2`, so check your rate limits before production traffic moves.

### "A saved transcript replays the same way from anywhere."

Claude Fable 5.2 thinking blocks that another account produced are dropped by the API. To keep the reasoning, replay each stored conversation through the account that created it or through an account linked to that one. Storage has a related duty: every `thinking` block must return to the API unchanged on each turn. That includes empty blocks, so a cleanup step that filters them out before saving should be removed.